**Five default next steps after an AI policy check**

Once policy gaps have been reported, the lawyer needs to choose what happens next. Five options serve as defaults: draft the X, escalate, get more facts, watch and wait, or something else. They are meant to be adapted to the findings of the particular run. The choice among them rests with the lawyer, or in the skill's words, "The tree is the output; the lawyer picks." This decision tree closes the `policy-monitor` skill of the `ai-governance-legal` plugin in anthropics/claude-for-legal.